"Number check" is the name of the part that closes each research answer file in Anthropic's Clinical Trial Forecast skill. An independent checker writes it. The skill's integrator prompt tells the agent that maintains a report section's synthesis how to act on it. Where the check says CORRECTED, the agent uses the corrected value and either drops or flags the original. Where the check says unverifiable, the agent carries the number with an "(unverified)" mark. Every number keeps its primary citation.